Marisol runs a small bakery and films short clips of her bread on her phone. She wants to turn them into videos with a catchy opening and on-screen text, and she would like to do that work in Claude, which she already uses. Her question is whether anything connects Claude to video editing.

HyperFrames by HeyGen does. It is a connector listed in the Claude marketplace, and its listing describes its purpose in one line: "Edit videos, build motion effects, hooks and captions with Claude." That covers what Marisol is after, since she needs her clips edited, an opening hook and captions.

To get it, she opens the HyperFrames by HeyGen page at claude.com/marketplace/plugins/hyperframes-connector and selects "Add to Claude," which opens in a new tab.